**Which Asn and Asp sequence pairs should worry me most in a designed binder, and does the Binder Gauntlet script catch them all?**

For Asn deamidation, the developability reference of Anthropic's Binder Gauntlet skill lists N-G, N-S, N-T, N-N and N-H. N-G is the highest risk, the ranking given is NG ≫ NS > NT/NN, and flexible, exposed loops deamidate fastest. For Asp isomerisation, meaning iso-Asp formation, it lists D-G (highest), D-S, D-T and D-D, and the same exposure logic applies. The script has a gap on the Asp side: it counts only the two commonest motifs, D-G and D-S, so D-T and D-D are missing from its counts.